A litigation counsel planning follow-up document requests cares less about what the timeline shows than about what it is missing. She needs to know where the record goes quiet and why.

The Gaps section of the working chronology, built by the chronology skill in Anthropic's claude-for-legal litigation-legal plugin, lists three things. Date ranges with no events come first, prompting the question of where the documents for that period are. Next are events expected to be documented but missing; the template's example is "contract amendments between 2024-06 and 2025-03 — not produced". Last are unreadable sources, meaning those declared in the plugin's CLAUDE.md configuration but not accessible in that run, such as "Everlaw production — no MCP connector; export needed".

The skill tells Claude to name an inaccessible declared source there explicitly instead of silently proceeding. She can thus tell a missing document from one that simply could not be opened.